**Measure compaction from the summary text**

The compaction summary is the text that replaces older turns when the Claude API's `compact_20260112` context edit (beta `compact-2026-01-12`) fires, and it is the right thing to inspect when measuring what compaction costs. The agent's context at the end of the run is a poor substitute, since it can contain reads made after compaction fired. In the Python Claude Cookbook notebook (March 20, 2026), the notebook's own run object logs events, and the summary is read from there:

```python
compaction_events = [e for e in compaction_run.events if e["kind"] == "compaction"]
summary_text = compaction_events[-1]["summary"]
```